**Field guide: handling Claude Science sessions in a Compliance API export**

The Claude Science desktop app runs on the user's machine, so its conversations come back from the Compliance API's local session endpoints (Claude Enterprise only; coverage of some products is in beta).

**Recognizing them.** Look for `product_surface` equal to `claude_science`. The neighboring values are `cowork` (Cowork in Claude Desktop on the user's machine), `claude_code` (Claude Code), and `claude_in_chrome` (the Claude in Chrome extension's built-in chat). A `null` means the product was not recorded, so a filter on `claude_science` will not match such a session.

**Records nobody typed into.** The app does background work of its own, such as naming the conversation, and the list can include separate sessions for it. App version affects where that work lands:

- On newer versions, background work includes the reviewer and delegation tracks.
- On older versions, some of it appears as extra messages within the conversation's own transcript.

**One conversation, two records.** Each local session record maps to a single client session ID. A new conversation or a cleared context creates another record, and a Claude Science conversation that continues across some app updates also appears as two sessions. None of this signals a fault.

**Telling real duplicates from look-alikes.** Two rows are the same session only when their `id` values match. Repeated exports should deduplicate on `id` for sessions and again on `id` for transcript messages. Matching on user plus `created_at` fails, because `created_at` can shift between runs. Compare IDs as whole strings: they are opaque, and the format might change without notice.